Was the customer charged? That is what the developer of a construction bid estimator needs to know after a call meant to be paid by a contractor returns 503 `overloaded_error` with no estimate.

No charge was made. Under linked billing, the Claude API beta that bills a request to a customer's Claude organization, this error means that the API couldn't confirm whether it can bill the customer. It therefore didn't serve the request and didn't bill it.

The developer should retry with backoff. When the response includes a `retry-after` header, the wait should last at least as long as that header says.

The same retry logic belongs on the estimator's other calls too. A request that bills no customer gets this 503 when the Claude API can't read the billing settings of the developer's own organization.